A property-management company already exposes its maintenance records through a remote MCP server, a service that other software connects to over the network. To let a tenant-support assistant use it, a developer wrote a relay program that sits between Claude and the server and passes calls back and forth. She asks whether the relay is needed at all.

The MCP connector offers a direct path. It launched in beta on May 22, 2025, and allowed developers to connect to remote MCP servers directly from the Messages API, the Claude API's interface for sending messages to Claude. The connection is made from the Messages API itself, which is the job her relay was doing.

Two conditions came with the launch: the feature was in beta, and the servers it was described as reaching were remote ones.